The notes closing the `start` skill in Anthropic's productivity plugin give Claude standing guidance. They call nicknames critical and say to "always capture how people are actually referred to." If a data source isn't available, Claude should skip it and note the gap. They also state that memory grows organically through natural conversation after the bootstrap, the first-run process that builds Claude's initial workplace memory.